# Exercises: Managed Agents webhook deliveries, with answers

Anthropic can notify an HTTPS endpoint by signed POST when a Claude Managed Agents session changes state. Try each exercise before reading its answer.

**1. An agent stops to wait for a tool approval, and a `session.status_idled` webhook arrives. List the fields in its `data` object.**

There are five: `type`, `session_id`, `organization_id`, `workspace_id` and `id`. The last is deprecated and holds the same `session_01XYZ...` value as `session_id`.

**2. A colleague says, "The `id` in the payload is `session_01XYZ...`." Another says it is `whe_9d5c1f7e...`. Who is right?**

Both are reading real fields. The second colleague is looking at the top-level `id`, which identifies the event and equals the `webhook-id` header. The first is looking at `data.id`, the deprecated field that identifies the resource. The two must be kept apart in code.

**3. You want to chart the times at which Anthropic attempted deliveries to your endpoint. Will `created_at` do?**

No. It reports when the event occurred, so it says nothing about the attempt. Plot the `webhook-timestamp` header instead.

**4. Three services answer their deliveries with 200, 202 and 204. Which of them acknowledged?**

All three did. No particular success code is required, and any status in the 2xx range counts as acknowledgment.

**5. A Python handler needs the current state of the idle session from exercise 1. Write the call.**

```python
session = client.beta.sessions.retrieve(data.session_id)
```

Here `data` is `event.data`, taken from the event that `client.beta.webhooks.unwrap()` returns once the signature is verified.